Whether a tool server is remote or private determines how the Claude Managed Agents beta reaches it over the Model Context Protocol (MCP). A remote server is connected through the HTTP endpoint that it exposes, while a private one is connected by way of MCP tunnels. Anyone building such a server should implement streamable HTTP. An existing server that speaks only the deprecated SSE transport still works, thanks to a fallback that happens automatically.